**The "Uploaded file is too large" error in Claude**

"Uploaded file is too large" is the error Claude shows when you try to upload a PDF with more than 1000 pages. PDFs are limited to 1000 pages, so anything longer can't be uploaded. When working with larger files, consider dividing the document into smaller sections so that each one stays within Claude's upload limits.